**Can I echo a streamed turn back unchanged after a mid-stream model switch?**

*We stream replies from the Claude Messages API with the `fallbacks` field set. Sometimes the first model writes a bit, gets declined, and a second model takes over. I assumed I could just append every block to the history as usual.*

That assumption fails in exactly this case. With server-side fallback (beta), where the API reruns a refused request on a fallback model, a streamed response can contain partial output from the first model. When it does, certain blocks have to be omitted from the assistant turn you send on the next request. The "Send the turn back" guidance in Anthropic's documentation lists which ones. The `fallback` block, which marks the handover between models, stays in place, and later requests keep the beta and `fallbacks`.